**Q: What exactly gets checked when the estate brief compares accounts to the plan?**

Step 5 of the estate-and-tax-brief skill in Anthropic's Claude for Financial Advisors plugin checks each account and position against the estate plan on two questions.

The first is whether the titling matches. The skill's example is a plan that says "held in the Smith Family Trust" while the account is still titled individually.

The second is whether the named beneficiary lines up with the plan's intent. Examples of a mismatch include an ex-spouse still listed, a minor named directly with no trust or UTMA wrapper, and no beneficiary on file at all where one is expected.